An administrator is the person to ask when the web console of a self-hosted Claude Managed Agents server reports that logging in hasn't been set up there. Entering the server API key is no way around it, because the console doesn't accept that key. What's needed is sign-in setup, which an administrator performs once for the server.